Some assets sit in jurisdictions whose maintenance rules the IP Counsel plugin (`ip-legal`) does not know, so they cannot be scheduled confidently. For these, Claude is instructed to mark the asset `agent_managed: true`, attach a TODO to confirm with the foreign associate, and create a stub in the register's `custom_rules` block. The handling is set out in the deadline-computation step of the initialise mode of the `/ip-legal:portfolio` skill in Anthropic's claude-for-legal repository.